The D&B Digital Audiences plugin for Claude covers over 80,000 audience segments, according to its listing in the Claude marketplace. Those segments span Dun & Bradstreet and the company's data partners. Dun & Bradstreet describes marketers and media teams as the people who discover and explore them, working directly within Claude.